**Surely I have to paste a full sample object into the prompt before Claude will return JSON with nested lists?**

A sample object isn't required. One sentence can name each key and give its shape in parentheses, as Anthropic's customer-feedback prompt does:

```text
Analyze this feedback and output in JSON format with keys: "sentiment" (positive/negative/neutral), "key_issues" (list), and "action_items" (list of dicts with "team" and "task").
```

The parentheses do three different jobs: they list the allowed values for `"sentiment"`, declare `"key_issues"` a list, and describe each `"action_items"` entry as a dict with two keys.

This is a prompting technique. When the JSON must follow a schema, use Claude's structured outputs feature instead, unless you need more flexibility than a schema allows.